For a side-by-side comparison of answers across model versions, a tooling engineer at a semiconductor firm collects every assistant message from Claude Code transcripts. Some have no model attached, and the engineer considers copying the value from a neighboring reply.

That would mislabel them. In the Compliance API local session messages endpoint (Claude Enterprise only), `provenance` records how content was captured. A `null` value means verified content captured by the Claude API. Among such messages, assistant turns name the serving model in `model`, for example `claude-opus-5-6`, while user messages have `null`.

An assistant message whose `provenance.type` is `client_asserted` was supplied by the client as history and matched no captured response. Its authorship is unverified and its `model` is `null`. Filter in Python before comparing:

```python
verified = [m for m in page["data"]
            if m["role"] == "assistant" and m["provenance"] is None]
```